An organization that has a commitment on its executor model might expect consultations with the advisor model to be covered too, but they are not. In the Claude API's beta advisor tool, the executor does the task, the advisor supplies strategic guidance, and each is considered on its own. Getting both covered takes a commitment on the executor model plus another on the advisor model, because Priority Tier works model by model.